**Briefing: When a Startup Exits the Scale Stage**

*Subject:* exit criteria for the Scale stage, which follows Idea, MVP and Launch in Anthropic's "The Founder's Playbook: Building an AI-Native Startup."

*The condition.* The guide treats exit from Scale as a threshold event, not a single milestone. The threshold is that the company is sustainable even as the founder, increasingly, is not directly running day-to-day operations.

*The evidence.* A company at the threshold has demonstrated systematic growth and has built organizational governance and compliance infrastructure that satisfies the most demanding external reviewers. It also has a solid answer to this question: "If a well-funded incumbent copied your product today, would your users stay?"

*The usual forms.* The threshold typically appears in one of three ways:
- sustainable profitability at a scale that no longer requires external capital
- IPO-readiness
- acquisition

Whichever form it takes, the guide says growth must be systematic and auditable, the product moat must stand up under scrutiny, and the organization must be operationally mature and sustainable.

*The reviewers.* Pressure and skepticism at this stage come from public investors, analysts, regulators, enterprise procurement teams and acquirers. Their review covers what the product can do and also the company's governance, compliance posture, financial controls and strategic narrative.

*The moat.* For an AI-native startup, the guide says defensibility should come from accumulated depth: the expertise embedded in the product, the depth of its integration with other tools and platforms that users depend on, and proprietary system data and workflows. It adds that founders who have been building consistently in one direction, on consistent infrastructure, now have something hard to replicate.